**Q: Customer forgot to give a material for one part out of several. That kills the whole quote in claude-for-manufacturing, right?**

No, it stops only that line. On the claude-for-manufacturing intake form, each line item has a `material` field, typed as string or null. The field is required, and its value is null if the customer never stated a material. The `quote-build` skill, which consumes the intake form, then blocks that particular line. The other lines are quoted, and the line without a material is listed as blocked. A field that was never stated is the kind of gap that the intake form treats as missing, which calls for a question to the customer.